Sina Hosseini runs the internal LLM gateway that her company's developers send their Claude Code traffic through. Every request arriving at the gateway looks much the same to her, and she asks whether Claude Code can attach any extra hints for a gateway to read.

Claude Code 2.1.273 added five request headers meant for LLM gateways: `x-claude-code-request-class`, `x-claude-code-agent-type`, `x-claude-code-prev-tool-durations`, `x-claude-code-compaction` and `x-claude-code-context-compacted`. These headers are opt-in, so upgrading to 2.1.273 does not by itself add them to her traffic. To receive them, Sina has each developer's environment set one variable before Claude Code starts:

```bash
export CLAUDE_CODE_GATEWAY_HINT_HEADERS=1
claude
```

With `CLAUDE_CODE_GATEWAY_HINT_HEADERS=1` in place, the developers' installs are opted in to the five gateway headers.